# Worked example: from domain expertise to a moat

Anthropic's Founder's Playbook for building an AI-native startup says agentic AI lets founders who have never written a line of code build products that solve sophisticated problems from their domain expertise. Its medical billing illustration shows how that expertise can become a moat, an advantage competitors find hard to replicate.

**Capture.** The founder of a billing tool shares what they know with Claude through extended conversations, projects and memory. Industry jargon, regulatory gotchas, edge cases, frustrations and the reasons obvious answers fail all go into a structured, searchable context.

**Codify.** Recurring workflows become Skills, reusable routines that the playbook says Claude runs the same way every time. Its sample routines are "how I audit a commercial lease" and "how I triage a patient intake form." Over months, it claims, the accumulated material becomes a proprietary knowledge substrate that no generalist AI can match.

**Encode.** In the illustration, a generalist AI medical billing tool breaks on 340B drug program claims, while the founder's tool has specific logic for them. Claude Code helps translate the common frustrations of professionals in the field into validation logic, prompt refinements or a Model Context Protocol (MCP) integration with a niche industry system that competitors haven't heard of.

**Test.** The accompanying exercise asks the founder to name one edge case that a generic competitor would definitely get wrong in the vertical. Working with Claude Code, the founder builds a dedicated test case for it, explicitly not a unit test, drawn from a scenario they have actually seen. Each similar edge case is added when it surfaces, so that the suite becomes "a map of your moat."